**Keeping the files an agent produces**

A report that a Claude Managed Agents agent saves to an arbitrary place in its container is not persisted. To be kept, and to appear in the Files API (in beta) when the application passes the session's ID as `scope_id`, the file has to go in one directory. The Claude Cookbook data analyst's system prompt therefore directs the agent to write `report.html` to `/mnt/session/outputs/`.